**My parser expects some text or a `thinking` block first. Since I started forcing tool calls on Claude Opus 5, neither shows up. Is quality suffering?**

Both absences are expected. With forced tool use in the Claude API (`tool_choice` type `tool` or `any`) on a model that accepts it, such as Claude Opus 5, the response starts with the `tool_use` block. Claude writes no explanation beforehand, even if you ask for one. It also skips thinking, so there is no `thinking` block to parse.

On quality, Anthropic's testing suggests that leaving out the explanation doesn't reduce performance. Update the parser to handle a leading `tool_use` block. If you want Claude to think or explain first, use `auto`, though it might then answer without calling a tool.